**Planning a rollout: which model IDs and platforms work with server-side fallback?**

*I need the list for a compatibility table.*

Server-side fallback, where the API retries a refused request on another model and returns one response, is a beta on two platforms: the Claude API and Claude Models on Google Cloud (Anthropic managed). Requests opt in with the beta header `server-side-fallback-2026-07-01`.

Ten models support it:

- Opus: `claude-opus-5`, `claude-opus-5-5`, `claude-opus-5-6`
- Sonnet: `claude-sonnet-5-5`, `claude-sonnet-5-6`
- Fable: `claude-fable-5`, `claude-fable-5-1`, `claude-fable-5-2`
- Mythos: `claude-mythos-5-1`, `claude-mythos-5-2`

Mark both platform columns in your table as beta. Note also that Fable has three supported versions, while Mythos has two.